**Narrowing a parent's project report to eligible organizations**

Four organizations sit under a parent, and one of them lacks access to project tags. A Usage and Cost Analytics API request made with the parent's key that groups or filters by project gets a `400` if it reads that organization. Naming only the other three fixes this, subject to the other parent-organization rules. The list goes in `organization_ids`, which is `OrganizationIDs` in Go, `OrganizationIds` in C#, `organizationIDs` in PHP, `organizationIds` in Java and `organization_ids[]` in curl. Project reporting is in beta, under the header `analytics-usage-cost-2026-08-24`.